Among the divergence areas named by `bar-prep-questions`, a Law Student plugin skill in Anthropic's claude-for-legal repository, is civil procedure. A divergence area is one where the majority or Uniform Bar Exam rule and a jurisdiction's own rule can differ. Here the split is between the Federal Rules of Civil Procedure (FRCP) and state rules. The skill cites the California Code of Civil Procedure for three differences: 170.6 peremptory challenges, demurrers versus 12(b)(6) motions, and a different discovery scope.